An incident checklist for a Claude Enterprise account shouldn't mark stored data, Cowork links, or API keys as handled just because the member was signed out. Whatever sits on a device remains there afterward. A computer that was linked to Cowork is still linked. Every API key goes on accepting use, even an Admin API key made by the same person. None of these is ended by `POST /v1/organizations/users/{user_id}/sign_out`, the Admin API's beta request for signing a member out everywhere.